A security company is budgeting for an internal threat-research assistant and intends to keep its data in its own S3 bucket. The project plan lists engineers for setup but nobody for ongoing work, on the assumption that Anthropic staff will handle any reviewing.

Enterprise Frontier Safeguards (EFS), in beta on Claude Platform on AWS, moves that job to the customer. Customer-owned storage, meaning the company's own bucket, needs Anthropic Human Review turned off. With it off, people at the company's organization must review Safety Cases themselves.

Customer-owned storage isn't a step the company can skip while using EFS: only the customer-managed key is optional, and stopping use of the bucket takes the workspace off EFS. The plan therefore needs named reviewers who take on Safety Cases after setup, alongside the cloud admin and the Organization Admin who do the setup.